**So many prefixes in these Claude Tag responses! Is there a cheat sheet for `slch_`, `slws_`, `capp_` and `btgt_`, and are any of them Slack's?**

None of them are Slack's. All four belong to the Claude Tag API (beta, Claude Enterprise organizations only):

- `slch_` identifies a channel.
- `slws_` identifies a workspace.
- `capp_` identifies a Bundle, a named set of access such as connectors and repositories.
- `btgt_` identifies a Bundle target, one attachment of a Bundle to a channel or workspace.

Slack's own IDs appear separately, inside the `slack` object of a channel response:

```json
"slack": {
  "workspace_id": "T01ABCD2EFG",
  "channel_id": "C05HJKL6MNP"
}
```

Store both kinds, because List Slack Channels takes Slack's workspace ID while Bundle targets use the prefixed IDs.